**Coverage dropped when I removed our sampling tests. Any way to get it back?** Moving to the `anthropic` Python SDK 1.x, I cut tests proving our helper hands `temperature` and `top_p` to `messages.create()`. Now nothing checks that options get through at all.

Restore those tests and change what they assert on. Their real value was showing that your helper passes caller options on to the SDK, and that is still worth checking even though `temperature`, `top_p` and `top_k` have left the 1.x signatures.

Four Messages parameters that remain in 1.x make good substitutes: `stop_sequences`, `metadata`, `service_tier` and `max_tokens`. Pass one or more of them through your helper and assert that they arrive unchanged, just as the old tests did for the sampling arguments.